**Q: Does the Claude extension for Google Docs, Sheets, and Slides offer zero retention, and is it covered for HIPAA-ready organizations?**

Neither. Zero Data Retention (ZDR) is not available for Claude for Google Workspace, which is in beta. Standard retention applies: inputs and outputs are deleted from Anthropic's systems within 30 days, with the exceptions described in the help article "How long do you store my organization's data?". Because third-party inference (Amazon Bedrock, Google Cloud Vertex AI, Azure AI Foundry, or an LLM gateway) is not supported, the extension has no zero-retention deployment path today.

HIPAA-ready organizations are not covered either. Do not use the extension with protected health information.